Three developers at a travel booking company disagree about how to build their trip-planning agent. One wants to control every step of the loop, another wants a ready-made loop in TypeScript, and the third doesn't want to run any infrastructure.

Anthropic's commerce agent repository for Claude has a path for each, because it comes with reference implementations for building each agent on Claude's frameworks. The Messages API gives direct model access for full control over the agent loop, which suits the first developer. The Claude Agent SDK offers the same agent loop and tools that power Claude Code, in Python or TypeScript, for teams that want to build the harness themselves, which suits the second. Claude Managed Agents is a composable suite of APIs for building production agents without managing infrastructure, which suits the third. The team chooses how to build when it forks the repository.